**Two TypeScript habits to drop in a browser driver**

Developers who write class members as arrow-function fields need a different style for a browser driver in the Anthropic TypeScript SDK (beta). The SDK searches the prototype for the browser actions you implement, so each one must be an ordinary method. Copying member names straight from the tool's list works except in one case. The member that the browser toolset calls `type` takes a trailing underscore in TypeScript and is written `type_`.